**I'm new to Zoom's API. What permission do I ask for to show someone's profile, and what if I later want to change their settings?**

Ask for `user:read` to view a user profile and `user:write` to update user settings. Those descriptions come from the OAuth scopes reference in the Zoom plugin, a partner-built Claude plugin in the anthropics/knowledge-work-plugins repository. In Zoom OAuth, such permissions are called scopes, and an app requests them during authorization.

A third scope, `user:master`, gives full user access. All three have no suffix and so reach only the authenticated user's data. For an app that works across all users in the account, the reference lists the admin versions `user:read:admin`, `user:write:admin` and `user:master:admin`.